The owner of a secondhand vinyl shop rejects each inventory export by eye, saying only that it "isn't right yet." Her developer wants the checking to happen without her, but nobody has written down what finished means.

An outcome in Claude Managed Agents handles this. The session starts with a rubric, and the harness grades the agent's work against it and iterates. Grading needs criteria that are explicit and independently gradeable: "a good report" fails that test, while "a CSV with a numeric `price` column per SKU" passes.

Having no rubric yet is not a reason to skip the outcome. A starter can be drafted from the job description, marked as a starter, and tuned afterwards. For the record shop it might read:

- The output is a CSV with a numeric `price` column per SKU.
- Every row names an artist and an album title.